**Q: List the topics in the international-expansion skill's outside-counsel briefing.**

The briefing request drafted by the international-expansion skill in Anthropic's employment-legal plugin has 13 items:

1. Entity and engagement structure
2. Employment contract requirements
3. Termination
4. Mandatory benefits and employer contributions
5. Restrictive covenants
6. Employee representation
7. Data protection
8. Work authorization
9. Industry-specific rules
10. Contractor/independent-contractor risk
11. Equity / incentive compensation
12. Day 1 compliance
13. The top 2-3 things that surprise US companies hiring there for the first time

The last item also asks counsel what they wish clients had asked earlier, and what has changed recently that a US team might not have caught.